The address https://claude.ai/admin-settings/security-center leads to the Security posture page in claude.ai. In the navigation, the page is the **Security posture** item under **Organization settings**. Once it opens, its heading reads **Security Center** instead. The heading's wording also appears in the **Turn off Security Center** action and in the **Security Center is off** message shown while the page is turned off.